**Timing and scope choices when asking Claude for a summary**

An application that requests a Claude-written summary of earlier messages, through on-demand compaction in the Messages API, has several options. Retaining the most recent turns verbatim behind the summary of older ones is keep-tail compaction. Continuing on the complete history until the summary is ready to be swapped in is background compaction. Code that uses the SDK tool runner, which automates the tool-use loop, can have the request sent after the turn in progress and its tool calls end by calling the tool runner compaction helper.